A platform engineer expects that moving her company's AI coding tools onto reserved capacity will mean weeks of rewriting client code, and she asks how it went for others.

For Palo Alto Networks, which uses Claude on Google Cloud, the switch was small by its own account. The company's Claude Platform case study calls the seamless SDK (software development kit) integration crucial for deployment. Gunjan Patel, Director of Engineering, described connecting to Google Cloud's provisioned throughput, meaning capacity arranged in advance: "The SDK to integrate provision throughput was seamless. We just changed the endpoint and it just worked." The endpoint is the address that requests are sent to, and changing it was the step Patel named. Provisioned throughput, together with Google's GSU (Generative Service Units), let the company scale its Claude implementation efficiently.